**Why a streamed tool argument fails to parse as JSON**

Feeding a string like `{"location": "San Fra` to a JSON parser fails, yet that is what a single delta can contain when the Claude Messages API streams a tool call. The deltas of a `tool_use` block are partial JSON strings, each covering only part of the tool's input:

```json
{"type": "input_json_delta", "partial_json": "{\"location\": \"San Fra"}
```

The fragment is found in `partial_json`, and the delta type that identifies it is `input_json_delta`.